**File download 404s inside the agent sandbox, but the file exists**

I've confirmed the file is there. Code in my Claude Managed Agents `limited` cloud sandbox still gets a 404 from the Claude API when downloading it. Uploads do the same. Where do I look?

**Answer:** Look at who owns the API key. In Claude Managed Agents (beta), file upload and download requests sent from a `limited` cloud sandbox can fail with a 404, and the message says nothing about the cause, which is why it resembles a missing file. Find out which organization the key in your sandbox code belongs to. If it belongs to another organization, move the upload or download call out of the sandbox.